**Batch requests and token counts aren't resumed by the SDK**

Submitting work through the Message Batches API means the Claude SDK won't continue a paused turn for you. Token counting is excluded in the same way, and so is a request whose `thread` field (spelled `Thread` in the C# and Go SDKs) you set without the thread helper. The capability missing in these cases is automatic resuming, part of the SDK's support for the Resumable Messages beta. Where it does apply, the thread helper and the tool runner handle resuming.